Callum's allow list at a biotech firm identified certificates by their hash, and his PCs were split between older and newer builds of the scientists' research app. He was about to replace the old entry with the new one.

For the Claude Science desktop app on Windows, admins who allow by SHA-1 thumbprint (the hash that identifies one certificate) should keep both entries until every PC runs version 0.1.61 or later:

- From version 0.1.61: `60C2D9C51F09822FFF4F194DE9EEDB67451292D1` (valid until October 28, 2027)
- Through version 0.1.60: `0D7581D2C51C59DF686C3000C70BF543F9F6C6CB`

Allowing the publisher, Anthropic, PBC, is the preferred approach, because a renewed certificate has a new thumbprint. Access to the standalone app ended on December 16, 2026 (January 8, 2027 for Enterprise), and Claude Science is now in Claude.